**Background command time limit in Claude Code: where it applies**

The background time limit in Claude Code restricts how long background Bash and PowerShell commands can run, and it applies only to sessions that run unattended. Examples of unattended sessions are a run with the `-p` flag (non-interactive mode), an Agent SDK application, a CI job, and a cloud session. A local session that you work in yourself, from a terminal, the desktop app, or the VS Code extension, puts no time limit on background commands.